**A tool call that outlasts the connection**

Ines maintains a Model Context Protocol (MCP) server for a genomics lab. One tool aligns sequences for about forty minutes, and her workaround is a second tool called `check_job` that callers hit by hand with a job number she invented.

The MCP Tasks extension covers this pattern. It lets certain requests be augmented with tasks, which are durable state machines carrying the execution state of the request they belong to. The client polls a task and retrieves the result later. Each task is uniquely identified by a task ID, and the server generates that ID.

The design comes from SEP-2663, created 2026-04-27. That proposal has Final status and is preserved as a historical record, so Ines should check the current MCP specification and its changelog for the authoritative requirements before she builds.